**Do I have to choose between filtering and grouping?**

*My understanding was that Claude's usage report does one or the other, so I fetch everything grouped by model and discard the non-US data in my own code.*

There's no need to choose: one request to `/v1/organizations/usage_report/messages` can carry both. A filter narrows which usage is included, and `group_by[]` splits what remains. These parameters keep only the `us` geo and divide the daily results by model:

```text
inference_geos[]=us&group_by[]=model&bucket_width=1d
```

Put them in the query string next to `starting_at` and `ending_at`, and your client-side discarding step can go. This is the legacy Usage and Cost API, which works for Claude Console organizations with Admin API credentials. The Usage and Cost Analytics API, in beta, is the one for new integrations.